**Can I use `cache_missed_input_tokens` to calculate what a cache miss cost me?**

*It came back larger than `usage.input_tokens`, which looks like a bug.*

It isn't a bug, and the number isn't meant for billing. In Claude API cache diagnostics, the four reasons `model_changed`, `system_changed`, `tools_changed` and `messages_changed` carry this integer:

```json
{"type": "system_changed", "cache_missed_input_tokens": 41850}
```

It estimates how many input tokens fell after the point where the request diverged from the previous one, which indicates how much cacheable prefix was lost. The API derives it from byte lengths before tokenization, so it can differ from `usage.input_tokens` and occasionally exceed it. Read it as an indicator of magnitude.